Two problems get a prescribed response during protocol generation. A missing MCP server, which the research step requires, calls for Claude to explain how to install it. A failed step calls for an offer to retry or to exit. In either case, the work done so far has been saved automatically in waypoint files. These responses make up the error-handling requirements of the clinical-trial-protocol skill, published in the anthropics/healthcare repository on GitHub.